**Sending a version or a workspace ID when listing batches**

A request that lists Message Batches through the Claude API can carry a version string and a workspace ID as HTTP headers. Neither one is marked as required for `GET /v1/messages/batches`, the List Message Batches endpoint, and each takes a string value. The version goes in the header called `anthropic-version`, with a value such as `2026-10-21`. The workspace ID goes in the header called `anthropic-workspace-id`.